When you plan infrastructure for Claude Code sessions in a self-hosted environment, the basic parts number three: the environment, its runners, and the sessions. Set aside one more machine, or one more Kubernetes pod, inside your network and apart from all runners if you want those sessions to use Claude Tag bundles (named sets of access such as connectors and allowed domains). That dedicated machine or pod is for the fourth part, the self-hosted Agent Proxy, which is in public beta.